**Design note: one Claude Platform workspace per product, and how far that scales**

**Proposal.** Our studio ships many small products on the Claude API. We will create one workspace for each product, because a workspace dedicated to a project or product lets Claude Platform track its usage and costs separately while billing stays centralized in the organization.

**Capacity.** An organization can have up to 1,000 workspaces by default. Two kinds are left out of that count: archived workspaces and the default workspace. When a product is retired, archiving its workspace takes it out of the count. Creating a workspace at the limit returns a `400` error with the message `Workspace limit reached`, and going beyond 1,000 means contacting our account team.

**The default workspace.** Every organization has one. It cannot be renamed, archived or deleted, so it can neither carry a product name nor be retired along with a product. No product will be assigned to it.

**Operating rules.**

- Settle the structure before creating anything, weighing billing, access control and usage tracking needs.
- Give each workspace a name that shows its purpose, in the style of "Production - Customer Chatbot" or "Dev - Internal Tools".
- Configure spend limits and rate limits, to prevent unexpected costs and to share resources fairly among products. Workspace limits can hold a product below the organization's limits but cannot raise them.
- Review each workspace's membership periodically, so that only appropriate users keep access.
- Follow workspace-level consumption through the Usage and Cost Analytics API.